"Claude in Academy" is the organization setting under which members can ask Claude questions on Claude Academy, Anthropic's learning site. Those questions and Claude's answers aren't saved to chat history, either in Academy or in Claude. They aren't added to memory, and they aren't used to train models. They are retained, though, under the data retention settings that the organization already has.